**I just took over admin duties and want to see how our Claude Code managed settings are set up before I touch anything. Is there a call that shows the mode we're in and how the groups are ordered?**

Yes. The Claude API has a beta endpoint named Get Claude Code Managed Settings Configuration:

```
GET /v1/organizations/claude_code/managed_settings/configuration
```

It retrieves two things about your organization: the Claude Code managed settings mode and the RBAC Group order. For the settings attached to a particular RBAC Group, a separate beta endpoint exists at `GET /v1/organizations/claude_code/managed_settings/rbac_groups/{rbac_group_id}`. When you are ready to change the mode or the order, a `POST` to the same `configuration` path does that.